**Interface specification: Stop and Archive buttons for a Managed Agents thread panel**

The console described here lists the threads of a Claude Managed Agents (beta) multiagent session: the primary thread, where the coordinator agent runs, and one row per subagent thread. Each control maps to a platform behavior that its label has to reflect.

**"Stop this thread" (subagent rows).** The button sends `user.interrupt` with `session_thread_id` set to the row's thread, which confines the interrupt to that thread:

```json
{"type": "user.interrupt", "session_thread_id": "<thread id>"}
```

**"Stop everything" (panel header).** The button sends the event with no thread named:

```json
{"type": "user.interrupt"}
```

All non-archived threads in the session are interrupted, and the primary thread is one of them. An early mockup labeled this control "Pause coordinator". That label was rejected because omitting `session_thread_id` is not a primary-only stop; subagent threads halt too.

**Coordinator row with dynamic workflows on.** Separate rules govern what an interrupt does to open workflow runs and their threads. An interrupt that names the primary thread has the same effect on them as one with no `session_thread_id`. The stop button on the coordinator row therefore carries a warning about open runs whenever workflows are enabled, and it makes no promise to leave them untouched.

**"Archive" (subagent rows).** A thread must be idle to be archived, so the control has three presentations:

- Idle thread: enabled.
- Running thread: disabled, with a hint to use "Stop this thread" first, since a running thread needs an interrupt before it can be archived.
- Thread of a workflow run that is still open: disabled, with a hint that archiving is unavailable while the run is open.